For organizations on a Claude Team plan, the shared board for brainstorming with Claude starts out switched on. Anthropic's changelog put it briefly: "It's on by default on Team plans." The feature with that default is Claude Whiteboards, where Claude can map out a plan, group notes by theme, or turn the board into a doc or deck.